**Q: My desktop automation with Claude's computer use tool is hit or miss, even on a workflow that runs the same way every day. How should I write the prompt?**

Start by narrowing the task. The computer use tool, which gives Claude screenshot, mouse and keyboard control of a desktop, gets better results from a well-defined task with an explicit instruction for every step.

Since your workflow repeats, add examples too: put screenshots and tool calls from a successful run into the prompt. This helps for any repeatable task or UI interaction.

Finally, use the system prompt for what you already know. If the same set of problems keeps coming up, or you know ahead of time which tasks Claude has to complete, write explicit tips or instructions for those cases there.